**Q: I'm new to MCP apps. My widget just showed the user "Bad payload: SyntaxError: Unexpected token 'E'", and my server definitely sends valid JSON. What happened between the server and the widget?**

Most likely the result was too large. An MCP app is a server with an interactive widget rendered inline in chat, and the host (claude.ai or Claude Desktop, for example) sits between the two. According to the payload-budgeting reference of the `build-mcp-app` skill in the mcp-server-dev plugin, a tool result that exceeds the host's cap is replaced with a file-pointer string in place of your JSON. The widget then receives non-JSON in `ontoolresult`, and `JSON.parse` throws. The user sees something like the message you quoted, which gives no hint that size was the cause.